**Worked example: from a webhook to an error report for a Claude Managed Agents session**

A team runs a multiagent Managed Agents session that builds a report. They have registered a webhook in the Console, so Anthropic POSTs session state transitions to their HTTPS endpoint. One morning an HMAC-signed delivery arrives and no report has reached their system. Webhook payloads hold IDs only, so the delivery does not explain the cause.

An engineer with the Developer role opens the Console session viewer and searches the session list by ID. The row shows name, status, agent, tokens in/out, and cost. Inside the session, the timeline minimap draws one lane for each thread.

She opens the Inspector side panel and starts with the Threads tab, comparing status, context size, and cost per thread. She switches to the costliest thread and looks at its context-size chart. The Tools tab then lists each configured tool with call counts, failures, and median duration. One tool has failures, and she jumps to one of its calls.

Next she checks the Resources tab. It shows mounted files, repos, memory stores with this session's memory changes, skills under `/workspace/skills`, and files in `/mnt/session/outputs`, where the expected report is absent.

In the transcript, which is grouped by model request, she enters the tool name in the Filter events box and presses Enter to step through the matches, reading inputs and results. Downloading as JSON now produces a filtered export. Her error report attaches that file and the session URL with `?event={event_id}` appended, which deep-links to the failing call's event.